**Get Skill Usage and Get Plugin Usage: unnamed custom items**

Get Skill Usage and Get Plugin Usage are endpoints of the Claude Enterprise Analytics API. In chats reached by the session counting change of November 20, 2026, the API did not receive the names of some skills and plugins that Anthropic did not make, an organization's own among them. Get Skill Usage could omit those chats from such a skill's spend, lowering `estimated_overage_spend` and making `attributed_list_price` lower or `null`. Get Plugin Usage could report such plugins with the `plugin_name` value `third-party`. In List User Activity, `distinct_skills_used_count` could skip these skills.